`claude_code_review_config_updated` is an activity in the Claude Compliance API feed (`GET /v1/compliance/activities`) recording that Claude Code Review configuration was enabled or disabled for an organization. The required boolean `enabled` states whether code review is now on. Optional fields report the other settings: `environment_id`, `model`, `per_review_limit_usd`, `repo_monthly_limit_usd_cents`, `review_level`, `verification_enabled`, and `show_tips`, which says whether tip-style pull-request comments are enabled.